Hoping for more permissions, a librarian who builds reading-list agents asks to be moved from `user` to `developer` so she can set up a new environment for her sessions. On a self-hosted Claude Managed Agents server with single sign-on, that move wouldn't help, because the two roles have the same access to resources.

A caller with either role sees and changes only the agents, skills, sessions, vaults, and memory stores that they created. For environments, either role can list them, read them, and run sessions in them.

Creating, changing, and deleting environments, along with creating their keys, belongs to the `admin` role and the server API key, which see and change everything. The librarian's route is to ask an administrator to create the environment, and then to run her sessions in it under her existing role.